**Q: I added log and progress calls to my MCP server, so I figured a progress bar would just appear in my own client app. Nothing shows up. Isn't the server in charge of that?**

The server only does half of the job. In the Model Context Protocol (MCP), the server emits logging and progress notifications, but it does not control how they are displayed. Your client application has to set up callback functions that handle the incoming notifications, and it decides how to present them to users.

With the Python MCP SDK, that means writing a logging callback for log messages and a progress callback for progress updates, then passing them to the client. What those functions do is up to you: print text, update a progress bar, or forward the update to a browser.